Claude Haiku 5.5's account limit on thinking blocks says that a `thinking` content block works only in the account that produced it or in a linked account. The limit comes into play under one combination of conditions: the application stores conversations, and it later replays them through a different account. An application that does not do this is unaffected. A support chatbot that sends each follow-up turn from the same Claude API account that handled the first turn has nothing to change because of this limit.